A team may skip the customer-managed key, but not organization access or customer-owned storage. Choosing the key anyway disables some features. Skipping it does not necessarily avoid a lasting change, because the key and the storage are each able to enable, permanently, a record of access by Anthropic personnel to covered data. That record is called Access Transparency, and these side effects belong to the setup of Enterprise Frontier Safeguards (EFS), which is in beta on Claude Platform.